Turning reasoning off, or giving it a budget, looks like a quick saving on the Claude API, yet some current Claude models answer a disabled or budgeted `thinking` configuration with a 400 error. What the target model supports has to be checked before `thinking` is edited. Capping output with `max_tokens` is no alternative, because it only truncates the response. To make reasoning shorter, use the effort parameter (`output_config.effort`) on models that offer it.